**Q: Need a checklist: what gets removed from pending calls after a reconnect?**

In a Claude Managed Agents (beta) session with async tools, start from the custom tool calls and the calls whose `evaluated_permission` is `ask`, then drop four kinds:

1. Calls that have a result on the thread that made them.
2. Built-in or MCP calls that have a confirmation on the thread that made them.
3. Calls made by a `terminated` thread, which accepts no further input.
4. Calls made by an idle thread whose latest `session.thread_status_idle` event has `retries_exhausted`. The server closes those when the thread next runs.

The second rule covers built-in and MCP calls only. A custom tool call that you allowed still needs its result.